Claude Fable 5.2's writing was rated by early testers against two other Claude models. They placed it above the writing of Claude Fable 5.1 and found its clarity similar to that of Claude Opus 5.5. Even so, a final report that Claude Fable 5.2 produces after long agentic work has to make sense on its own, because its readers usually have not seen the underlying tool calls or files.